The same defect has shown up again on a line where a fix was put in and closed out earlier. The production supervisor digs up the old report and is tempted to copy its prevention paragraph into the new one, since the problem looks identical.

Claude, working under the root-cause-capa skill of the Claude for Manufacturing plugin, is told not to draft it that way. A CAPA is a corrective and preventive action record, and D7 is the step of the 8D (eight disciplines) report that prevents recurrence. Where the recurrence check found a prior CAPA that failed, the skill's instruction is that "D7 must address why the earlier fix did not hold", not simply restate it. For the supervisor, the new D7 therefore has to explain why the earlier action failed to stop the defect. D7 exists to stop the class of problem, and the earlier fix has already failed at that once.